**Inline `mcpServers` definitions and main-conversation context**

Defining an MCP server inline in a subagent's `mcpServers` field, rather than in `.mcp.json`, keeps that server out of the Claude Code main conversation entirely. Its tool descriptions then consume no context in the main conversation. Here the Playwright server is scoped to the subagent whose file contains it:

```yaml
mcpServers:
  - playwright:
      type: stdio
      command: npx
      args: ["-y", "@playwright/mcp@latest"]
```